**Q: Which SDK release does the Zoom plugin's quality-monitoring guide target?**

Version 6.7.2.26830 of the Zoom Windows Meeting SDK. The service-quality monitoring guide in the Zoom plugin for Claude (`partner-built/zoom-plugin` in the anthropics/knowledge-work-plugins repository) says so in its closing "Last Updated" line, which reads "Based on Zoom Windows Meeting SDK v6.7.2.26830". The guide covers monitoring video, audio and screen sharing quality during meetings, with material such as the `ConnectionQuality` enum, the `onUserNetworkStatusChanged` callback and the `QualityMonitor` C++ example class.